A retail chain's weekly report on Claude Enterprise spending lists fewer store managers than the company employs. The developer's cURL script makes a single request per API and treats the first response as the complete answer.

Results from the Spend Limits API and from the Usage and Cost Analytics API are paginated. Both use an opaque cursor, a marker of position that the client passes back without interpreting it. One response may hold only part of the organization.

The fix has two parts: set an explicit `limit` on each list request, and go through every page before computing totals or flagging people. For instance, the report can request cost rows with a `limit` of 1000 and effective spend limits with a `limit` of 100, continuing through all pages of each. The Spend Limits API is for Claude Enterprise organizations only and needs an Enterprise Admin API key.